# MCP Credential or Environment Variable Credential? A Vault Comparison

A vault in Claude Managed Agents (beta) holds secrets outside the sandbox where agent code runs. This matters because code in the sandbox can use a credential. A script that the agent was tricked into running could send the agent's key to an outside host, or read every customer's orders with it. Credentials in vaults are one control for that risk, alongside limited networking and approvals for risky actions.

The two vault credential types are bounded differently.

| Question | MCP credential | Environment variable credential |
| --- | --- | --- |
| Where is the secret? | Outside the sandbox | Outside the sandbox |
| What reaches sandbox code? | The credential never enters the sandbox | A placeholder |
| What limits it? | The MCP server URL it is for | The hosts the credential allows, its injection location, and the environment's allowed hosts |

An MCP credential is for a Model Context Protocol server at one URL. An environment variable credential is the type that code in the sandbox refers to, and that code sees the placeholder instead of the real value.

Neither type changes what the key is permitted to do. Managed Agents security settings leave a key's permissions untouched, so narrow them at the service that issued the key. The settings also do not secure the MCP server itself, your custom tools, or self-hosted infrastructure.

Limits in Managed Agents do not substitute for one another. Suppose an environment allows only the inventory service's host. That restriction still leaves the agent able to use its credential on the inventory service, because that host is one you allowed.